Late March 2027 replaces December 2026 as the target for the Model Context Protocol specification release that had been aimed at the earlier date. Regular March and September releases then follow on the recurring six-month schedule. The shift is the transition step proposed in SEP-3398, "Release Cycle Updates," an MCP process proposal that reached Accepted status on 2026-10-14.